When an MCP host hits a digest mismatch on one skill, it can fetch a fresh entry for that skill alone and leave the rest of the catalog unenumerated. When a server's listing is partial and leaves out a skill, the host can still obtain that skill's entry by URI. Both needs are met by `skills/get`, a method of the Model Context Protocol Skills Extension (SEP-2640, created 2026-04-23). Entries delivered by `skills/list` are already whole, so they need no such call to finish them.